A team that wants to know whether Claude Code's `/code-review` would have spotted the bugs it already shipped can test this directly. Old pull requests from the Git history are replayed through the review in an eval, and the bugs that the review fails to report become visible. Those misses then guide new `REVIEW.md` rules meant to raise the number of bugs caught. The Claude Code command that builds this eval and helps with the rules is `/eval-builder`, which is in public beta.